# Briefing: design choices in the Claude Code base action

**Subject.** This briefing covers technical decisions recorded in the CLAUDE.md of the base action in anthropics/claude-code-action, which runs Claude Code inside GitHub workflows.

**Runtime and language settings.** Bun is the runtime, and it serves two purposes: developers use it while working on the action, and the action uses it when it executes. The TypeScript configuration is strict, with settings specific to Bun.

**Structure.** The action is organized by the composite action pattern, in which one GitHub Action is made up of several steps. The base action uses that pattern to orchestrate its multiple steps.

**Providers.** The design is provider-agnostic. Three providers are supported: the Anthropic API, AWS Bedrock and Google Vertex AI. Bedrock and Vertex AI share an authentication method, OIDC (OpenID Connect), and each has its own switch. When `use_bedrock: true` is set, the action uses OIDC authentication for AWS Bedrock. When `use_vertex: true` is set, it uses OIDC authentication for Google Vertex AI.

**Time limits.** Timeout enforcement is done with a wrapper around the `timeout` command.

**Summary.**

- The runtime is Bun, for both development and execution.
- The structure is a composite action with multiple steps.
- The supported providers are the Anthropic API, AWS Bedrock and Google Vertex AI.
- The mechanism for timeouts is a `timeout` command wrapper.